**Checking many known files in one request**

An application that keeps its own record of, say, 60 Claude Files API file IDs can look them all up without paging. The list endpoint accepts as many as 100 IDs at once and answers with one page every time, leaving the `next_page` cursor as `null`. Such a request must omit both `limit` and `page`. The IDs are supplied as `ids[]` query parameters.